A developer building invoice-reconciliation agents for an accounting tool has set `inference.provider` to `bedrock` on a self-hosted Claude Managed Agents server. The cloud administrator has created an empty role for the server and asks exactly what it needs in order to call models.

Calling models on Amazon Bedrock has two requirements. First, the models that the agents use must be enabled in the AWS account. Second, the AWS identity that the server signs with needs both of these permissions:

* `bedrock:InvokeModel`
* `bedrock:InvokeModelWithResponseStream`

Grant them on the models and on the inference profiles in use. Profiles matter because the server by default prefixes each model ID with `us.anthropic.`, which names a cross-region inference profile.

The administrator should also know about a second pair: `bedrock:ListFoundationModels` and `bedrock:ListInferenceProfiles` on resource `*`, which the server needs unless `inference.list_models` is `false`.